**Briefing: The Oncall Memory in claude-tag-oncall**

**What it is.** In the claude-tag-oncall plugin (oncall skills for @Claude Tag in Slack), the oncall memory is one file for the workspace with one section per team, saved by the `oncall-init` setup skill. It holds channel naming patterns, rotation and services, the tools Claude can reach, runbooks and dashboards, and how the team runs incidents.

**Who reads it.** Every skill looks for it first and uses whatever is there. Without it, the plugin still works from what the channel shows, and it offers setup once.

**How it is first written.** Setup presents a report and saves only after a person confirms it.

**What Claude may add itself.** Dated reference lines are allowed:
- a newly available connector
- a recurring alert and its usual cause
- a Lesson: line that an investigation earned
- a Routines entry
- a hygiene proposal the team declined
- a playbook entry's hit and miss counts

**What needs a person.** Rules and policy lines change only when a person asks and confirms. These cover safety rules, alert-investigation exceptions, escalation and severity.

**Opting out of alert pickup.** By default the plugin has Claude pick up alerts unasked, once it has judged that a post is an alert or incident and not ordinary chat. A team that wants a channel or an alert left alone says so, and the exception is recorded in the memory.

**Promotion.** A recorded fact that has been confirmed three times, or has grown into a procedure, is proposed for promotion into the team's own runbook or policy doc. A person accepts the move, and a dated pointer stays behind in the memory.